The connector neutrality rule of Anthropic's small-business plugin supplies replacement phrases for words that rank one vendor over another in the same category. The four it prescribes are "whichever is connected," "the connected ledger," "a ledger (MYOB, NetSuite, QuickBooks, Xero, or Zoho Books)," and "the one the owner named as source of record." The source of record is the connector the owner names when a figure must come from a single place.